Copying grant commands from a colleague's shell history, an engineer at a ski-resort booking assistant notices `ar-us` in the address. Her product serves Claude through the EU multi-region endpoint on Google Cloud, so the commands need editing.

The key service for Enterprise Frontier Safeguards (EFS, in beta) has a service account address per region: `cmek-service@pinnacle-antfort-ar-us.iam.gserviceaccount.com`, with `ar-eu` or `ar-global` in place of `ar-us` for the other two. For each region that a platform's own Cloud KMS key serves, the matching account needs two roles:

```bash
gcloud kms keys add-iam-policy-binding KEY \
  --project=KEY_PROJECT_ID --keyring=KEY_RING --location=LOCATION \
  --member=serviceAccount:cmek-service@pinnacle-antfort-ar-eu.iam.gserviceaccount.com \
  --role=roles/cloudkms.cryptoKeyEncrypterDecrypter

gcloud kms keys add-iam-policy-binding KEY \
  --project=KEY_PROJECT_ID --keyring=KEY_RING --location=LOCATION \
  --member=serviceAccount:cmek-service@pinnacle-antfort-ar-eu.iam.gserviceaccount.com \
  --role=roles/cloudkms.viewer
```

Should the same key later cover the Global endpoint too, she runs both commands again with `ar-global`. Registering the key with Anthropic comes after the grants.